**Q: Mixed team here: some Macs, some Linux, two Windows laptops. Can one install line for the `ant` CLI go in our onboarding notes?**

Yes. The install script for `ant`, Anthropic's CLI for the Claude API, covers macOS, Linux, and Windows Subsystem for Linux (WSL):

```bash
curl -fsSL https://platform.claude.com/install/ant.sh | sh
```

Your Windows colleagues can run that command inside WSL. Add one warning for them: if they sign in with `ant auth login` inside WSL, they should run their code inside WSL too, so that it finds the sign-in. Signing in within WSL and then launching the script from outside it leaves the script without those credentials.